The error `streaming is required for operations that may take longer than 10 minutes` comes from the Anthropic Go SDK itself, before anything reaches the Claude API. For a non-streaming Messages request, the SDK uses the `MaxTokens` value to estimate how long the request could take. If that estimate is over 10 minutes, the SDK doesn't send the request and returns this error to the caller.